The boundary between actions that Claude Code takes without asking and actions that wait for a user's approval can be drawn in six different ways. Each way has a name, and together they make up the permission modes. At one end is Manual, where only reads go ahead unprompted. At the other is Bypass permissions, which skips all checks and belongs only inside an isolated container or virtual machine. The remaining four are Accept edits, Plan, Auto, and Don't ask.